How much a human is involved separates three kinds of AI deployment. Where a person reviews the output, the system is assistive; where a person could override it but usually does not, it is augmentative; and where nobody is in the loop, it is automated. Claude uses these labels when placing a system in its workflow during intake for an AI impact assessment, following the aia-generation skill in Anthropic's claude-for-legal AI governance plugin, ai-governance-legal.